A developer who sends a per-tool override to the Claude Managed Agents API with only `name` and `enabled` will see one more field when reading the entry back. That field is `type`, which duplicates `name`: an entry named `bash` has the type `bash`. The server works it out, so supplying it in a request's `configs` array for `agent_toolset_20260401` is optional, while code that parses responses can count on it being present every time.